**Change request returned: MCP tunnel upgrade through Argo CD (Claude Enterprise)**

*Submitted plan:* read the digests from the registry, update the manifests, and let Argo CD sync the new MCP tunnel release.

*Finding 1: nothing checks the signatures.* Anthropic's release workflow signs the Helm chart, `tunnel-gateway` and `tunnel-client`, but Argo CD doesn't verify those signatures, and neither does Helm or Docker. Run cosign 3 or later before each install or upgrade. Images that we build ourselves carry no Anthropic signature, so the check applies to the published artifacts only.

*Finding 2: the digests come from the wrong place.* Older signed releases pass the signature check as well. Take the chart version and all three `sha256:` digests from the MCP tunnel releases page.

*Required step:* fill in the digests and run this script, which checks the signature and provenance of each artifact under `us-docker.pkg.dev/anthropic-public-registry`.

```bash
(
  set -- \
    --certificate-identity-regexp '^https://github\.com/anthropics/(mcp-gateway|tunnel)/\.github/workflows/publish\.yml@refs/heads/main$' \
    --certificate-oidc-issuer https://token.actions.githubusercontent.com
  for REF in \
    us-docker.pkg.dev/anthropic-public-registry/charts/tunnel@<chart-digest> \
    us-docker.pkg.dev/anthropic-public-registry/images/tunnel-gateway@<gateway-digest> \
    us-docker.pkg.dev/anthropic-public-registry/images/tunnel-client@<client-digest>
  do
    cosign verify "$@" "$REF" > /dev/null &&
      cosign verify-attestation --type slsaprovenance1 "$@" "$REF" > /dev/null &&
      echo "Verified $REF" || exit 1
  done
)
```

Should the signing identity change, the releases page supplies the replacement for `--certificate-identity-regexp`.

*Approval condition:* attach the output. An artifact earns a `Verified` line only after both cosign commands pass, and the loop stops at the first failure. With three lines, deploy by those digests, copying the release to our private registry if the cluster uses one. With two or fewer, the release must not be deployed.